**Leadership keeps opening last month's slide deck**

Rival fitness apps ship weekly, and the competitor scorecard that Dmitri emailed to his VP is already out of date. Several versions now circulate as attachments, and nobody knows which is current.

A static teardown ages fast, so Claude Cowork lets Dmitri publish the scorecard as an artifact, which gives product leadership one link. In the task where the teardown was made, he asks:

```
Publish that teardown scorecard as an artifact. Keep a "what changed since last quarter" note at the top.
```

The note at the top shows readers what has moved. To refresh the scorecard, Dmitri re-runs the custom skill he saved for this audit (`/heuristic-audit`, which carries his rubric and scoring rules) or schedules that skill to run.